Sticky notes are how one developer tracks doubts about her museum audio-guide writer, a Claude-powered app scored by a model acting as judge. One note says a round's score rose too much for a one-sentence prompt edit. In a week, nobody will know which version it referred to.

The `/claude-api hillclimb` eval loop has a fixed place for this kind of doubt. Each round writes a `summary.json`, and a concern about an implausible jump goes there as a one-line string named `suspicious`:

```json
"suspicious": "Jump too large for the edit; judge may be rewarding longer intros"
```

Stored that way, the concern travels with the variant it describes. The full report viewer displays it as a warning badge. The note accompanies the hand check of several outputs and does not replace it.